**`--action_env=PATH` and `--host_action_env=PATH` for Bazel with Claude Code**

`--action_env` and `--host_action_env` are the Bazel options to set if Bazel 8 or earlier rebuilds each time you and Claude take turns building. Claude Code 2.1.347 (December 14, 2026) changed Claude's `PATH` to support its new `rm` check, which refuses to delete your home folder, the whole disk or a top-level system folder. Put both options in Bazel's config, filling in your own `PATH`:

```
--action_env=PATH=<your PATH>
--host_action_env=PATH=<your PATH>
```